**Setting and reading speed on Messages from PHP**

A PHP developer who wants to pass a speed setting to Messages, or to read a speed value under usage, should be on version 0.59.0 or newer of Anthropic's PHP SDK. That release, dated 2026-10-15, introduced the parameter under the name `speed` and the usage field under the name `usage.speed`.